After deciding that his parts-catalog assistant needs exact-word matching, a freelance developer starts sketching his own scoring formula. He counts matching words, then notices that filler words dominate the scores, and wonders whether a known method already exists.

One does: BM25, short for Best Match 25, is a popular algorithm for lexical search in retrieval-augmented generation (RAG) pipelines. Lexical search means classic text search for exact terms, and RAG means retrieving document chunks for a model such as Claude to answer from. Anthropic's Claude with Google Cloud's Vertex AI course uses BM25 as the lexical half of a hybrid search. It addresses his filler-word problem by weighting terms by rarity, so infrequent terms count more than common words like "a" or "the". He can run BM25 alongside semantic search, which matches by meaning, and merge the two result sets.